Up to 10 contacts can be created from phone numbers in a single call when Claude uses the Sent connector for SMS, WhatsApp and RCS messaging. Beyond creation, the contact features cover listing, viewing and deleting contacts, plus checking message counts and success rates broken down by channel. Sent's tool list has five contact entries: `contacts.create_many`, `contacts.delete`, `contacts.get`, `contacts.list` and `contacts.message_summary`.